**Think First, Act Second: how a demo coding agent is told to debug**

The GitHub repository anthropics/riv2025-long-horizon-coding-agent-demo holds an autonomous agent system that builds full-stack applications from GitHub issues, using AWS Bedrock AgentCore and the Claude Agent SDK. It was built for the AWS re:Invent 2025 demo and is now archived and no longer maintained. Among its prompts is `prompts/DEBUGGING_GUIDE.md`, titled "Debugging Guide for Autonomous Development", a document the agent is told to return to when it gets stuck.

The guide's core principle is "Think First, Act Second". It instructs the agent in these words: "ALWAYS use the Think tool before attempting to solve any problem." The guide's reasoning is that thinking is not overhead but an investment that prevents cascading failures. In the guide's templates, a use of the Think tool appears as a block of written reasoning marked `[Think]`.

That principle opens the guide's Systematic Debugging Framework, which has seven steps:

1. Stop and analyze, using the Think tool.
2. Root cause analysis.
3. Debugging by problem type.
4. The console.log strategy.
5. Common issues and solutions.
6. The 15-Minute Rule.
7. Verification after fixes.

Step 1 comes before any action. The agent names the issue and writes down four things: what should happen, what is happening, the possible root causes, and the steps it will take to investigate. The template reads:

```
[Think]: "I'm encountering [specific issue]. Let me analyze:
- Expected behavior: [what should happen]
- Actual behavior: [what is happening]
- Hypothesis: [possible root causes]
- Debug strategy: [investigation steps]"
```